A retail group runs its loyalty-app team as an organization under a parent organization. Two puzzles arrive about the Security posture page in claude.ai. One engineer has two custom roles, one with **Can view** and one with **Can manage**, and wonders which wins. An executive who is an Owner in the parent organization cannot see the team's page.

For the engineer, the first matching source in this order applies:

1. **Owner**, **Primary owner**, or a custom role with **Owner access**
2. **Can manage**
3. **Can view**

**Can manage** comes before **Can view**, so she can see the page, attest, and clear attestations.

For the executive, the location of the role is the problem. A member must hold the role in the organization itself, not in its parent organization. A member whose roles in the organization give none of the listed access cannot see the page.